# Feeding a Claude Enterprise MCP tunnel into a Kustomize workflow

Teams that ship plain manifests can run the tunnel stack without `helm install` or Argo CD. One condition decides whether this path is open: Kustomize and `kubectl apply` work only with the **Your own server certificate** option, where you issue the proxy's certificate from a dedicated certificate authority and no setup component or renewal job runs. The matching block in `values.yaml` is:

```yaml
certificates:
  serverCertSecret: tunnel-tls
```

**1. Render.** Helm 3.19 or later still generates the manifests. Change to the directory with `values.yaml` and use the chart version and digest that you verified.

```bash
helm template mcp-tunnel \
  oci://us-docker.pkg.dev/anthropic-public-registry/charts/tunnel:<chart-version>@<chart-digest> \
  -n mcp-tunnel \
  -f values.yaml > rendered.yaml
```

**2. Inspect.** Read through `rendered.yaml` and match the digest on each `image` to one that you verified. If your network has a forward proxy and you built an image on top of a verified one for it, that image shows your digest.

**3. Apply.** Hand `rendered.yaml` to Kustomize, or apply it directly with `kubectl apply -f rendered.yaml`.

**4. Wait for the rollout.**

```bash
kubectl -n mcp-tunnel rollout status deployment/mcp-tunnel
```

**5. Keep what later work depends on.** Note the chart version and digest alongside `values.yaml`, because each subsequent change uses them. Leave the `tunnel-connect` Secret alone, and leave `tunnel-tls` in place while `values.yaml` points to it. Renewing the server certificate before it expires is your job on this path.